**Seeing the token cost of a tool round trip**

Input tokens rise from one request to the next in a Claude Python SDK tool-runner loop, because the later request includes the tool call and its result. In an OpenTelemetry trace (beta) of a weather question to `claude-sonnet-5-5`, `gen_ai.usage.input_tokens` went from 397 to 484. The earlier `anthropic.messages.create` span was the one requesting the tool, and with content mode enabled its `gen_ai.output.messages` contained a `tool_call` part with the arguments `{"city":"San Francisco"}`. The attribute that tells the two spans apart is `anthropic.message.stop_reason`: `tool_use` on the first, `end_turn` on the last.